Volunteers at a nonprofit want a helper that searches the web for open grants. The developer defines the agent, tries to save it on the organization's own server, and gets a `400` error. Thinking the request was a fluke, she resends it three times with the same result.

Retrying won't help on self-hosted Claude Managed Agents. The server has `web_tools` settings, and an agent with web tools such as `web_search` or `web_fetch` has to agree with them. As long as the two conflict, both saving the agent and starting a session with it return `400`.

She should read the last part of the error message, where the server states the cause. From there she has two routes: edit the agent so that it fits the `web_tools` settings, or change those settings on the server.